A Claude Managed Agents approval gate waits indefinitely, but the sandbox beneath it does not stay hot forever. After a `bash` approval has sat for several minutes, the first execution following Allow can return `Tool execution was interrupted by a crash. Please retry.` The setup guide for the assistant-ui × Claude Managed Agents quickstart calls this expected. By its account, the tool result carries the error, the agent re-issues the command behind a second, fresh gate, and the warm sandbox runs it. The UI shows the failed attempt in red above the retry.